Savings of about 15% to 18% on Claude Opus 5.5, and about 19% on Claude Sonnet 5.5, are what Anthropic measured for the shorter prompt cache lifetime over the 1-hour one when no turn was preceded by a pause. The scenario is an unattended agent, one that receives a response and sends its next request seconds later. Whatever Claude model runs such a loop, leave prompt caching on its 5-minute default duration. The percentages come from Anthropic's internal runs and are directional, so a given workload may see a different amount.